**Where token acceptance shows up**

Acceptance of the connect token by Anthropic is visible in a container log. On a Kubernetes deployment of a Claude Enterprise MCP tunnel, pull the tunnel client's output from the gateway pods and filter it in bash or zsh:

```bash
kubectl -n mcp-tunnel logs -l app.kubernetes.io/component=gateway -c tunnel-client --prefix --tail=-1 |
  grep -E "relay authenticated|at capacity"
```

A match on `relay authenticated` is the sign you want. The filter also catches `at capacity`, which should not appear.